Priya runs the LLM gateway that her company's engineers send Claude Code traffic through, and she wanted incoming requests to carry more context than they did. Claude Code 2.1.273, released September 15, 2026, added five request headers intended for LLM gateways:

- `x-claude-code-request-class`
- `x-claude-code-agent-type`
- `x-claude-code-prev-tool-durations`
- `x-claude-code-compaction`
- `x-claude-code-context-compacted`

The headers were opt-in, so upgrading alone did not turn them on. To have Claude Code send them, Priya had engineers on 2.1.273 set one environment variable before starting Claude Code:

```bash
export CLAUDE_CODE_GATEWAY_HINT_HEADERS=1
claude
```

Anyone unsure of their version could run `claude --version` to check it.